**Q: Which AWS door do I go through for a Claude Mythos model if the conversation has to shift effort levels as it goes?**

That depends on the Mythos version. Per-message effort, the Messages API beta that changes effort for later turns through a system message, is listed for each version on a different Bedrock route:

- **Claude Mythos 5.1:** Amazon Bedrock, and not `bedrock-runtime`
- **Claude Mythos 5.2:** Amazon Bedrock (`bedrock-runtime`), and not the Amazon Bedrock list

Claude Platform on AWS includes neither version. Both need the beta value `mid-conversation-output-config-2026-07-01`, but it travels differently: `bedrock-runtime` takes it in the `anthropic_beta` array of the request body rather than as a header. Outside AWS, the Claude API lists both Mythos versions.